Voting, photos and recording management each have an example Zoom Team Chat sample in the repository list that comes with the partner-built Zoom plugin for Claude, part of Anthropic's `knowledge-work-plugins` repository. A voting bot is in `vote-chatbot`. A shortcut for managing recordings is in `zoom-team-chat-shortcut-sample`. Two bots deal in pictures: cat photos come from `catbot`, and Unsplash photos are sent into Team Chat by `unsplash-chatbot`. Zoom is the publisher of all four.